**Q: How do I upload my repo to Claude Code? I can't find an attach button and I've got hundreds of files.**

You don't upload anything. Claude Code reads your files on demand, so there is nothing to attach, and all you do is open it on the right folder.

In Claude Desktop, go to the "Code" tab, start a new session, and choose the folder of the repository you want to work on. In the terminal, change into the repository and start Claude Code from inside it:

```
cd path/to/your/project
claude
```

From there you can ask about the code directly, for example by requesting a short summary of what the codebase does, and Claude opens the files it needs.